An engineer at a trade association supports a Windows video app in which a guest will speak one language while the audience reads captions in another. He needs to tell the app about both.

The partner-built Zoom plugin in Anthropic's knowledge-work-plugins repository handles this with two separate calls in its Video SDK Windows example on live transcription. The transcription helper (`m_helper`, obtained from `getLiveTranscriptionHelper()`) has `setSpokenLanguage(language)` for the language being spoken and `setTranslationLanguage(language)` for the translation. Each takes an `ILiveTranscriptionLanguage*`, the SDK's language object, and `getLTTLanguageName()` reads that object's name:

```cpp
if (!m_helper || !language) return false;

ZoomVideoSDKErrors err = m_helper->setTranslationLanguage(language);
if (err == ZoomVideoSDKErrors_Success) {
    std::wcout << L"Translation language set to: "
               << language->getLTTLanguageName() << std::endl;
    return true;
}
return false;
```

The spoken-language version has the same shape.